**Why a Claude team member must sign in to a service the Owner already enabled**

A member of a Claude Team or Enterprise organization opens an enabled connector for the first time and is asked to authenticate with the outside service. That's expected: enablement by an Owner or Primary Owner makes the connector available but doesn't replace the individual sign-in, unless a shared credential is what the connector uses. The reason is that Claude enforces connector access permissions at the user level on these plans.